A smart-home agent dims lights and locks doors through custom tools. For extra context, its loop always resends the last few messages, on the assumption that the server will discard repeats.

On a Claude API message thread (beta, header `message-threads-2026-08-12`), the server already holds earlier turns and doesn't compare incoming messages with them. A message sent again can appear twice in the conversation, or the request can fail. Opening a continue request with Claude's previous response is one case that returns an error.

A continue request, marked `"thread": {"type": "continue", "previous_message_id": "<previous id>"}`, carries only what is new since that response. It usually begins with a `user` message. After an ordinary reply, that message is the resident's next instruction. After a response containing `tool_use`, it holds the `tool_result` blocks that answer the call. The agent still keeps its full history locally for replays.